**Q: I'm a tenant admin setting up our new Claude for Government deployment, and my wizard has "Seat tiers" and "Products" steps. A colleague at another agency never saw those. Is something off with mine?**

Nothing is wrong. The Claude for Government tenant setup wizard includes the **Seat tiers** and **Products** steps when the tenant has one active organization, so seeing them means that yours has exactly one. Seat tiers set each person's spend limits, and the optional **Products** step sets which Claude products your members can sign in to. If your colleague's tenant has more than one active organization, those two steps don't appear in the tenant wizard, because each organization's owner completes them in a separate organization setup wizard.